A job board's PHP importer asks Claude to classify postings. Its startup file makes one Claude request near the top and sets up OpenTelemetry further down. The developer notices that this early request isn't in the traces and suspects the exporter.

The order of setup is the thing to fix. With the Anthropic PHP SDK, the tracer provider (the OpenTelemetry object that produces and exports spans) must be registered before the first call that should be traced. Build the provider, register it globally, then create the client:

```php
// 1. Build
$tracerProvider = new TracerProvider(
    new SimpleSpanProcessor((new ConsoleSpanExporterFactory())->create()),
);

// 2. Register
Sdk::builder()
    ->setTracerProvider($tracerProvider)
    ->setPropagator(TraceContextPropagator::getInstance())
    ->buildAndRegisterGlobal();

// 3. Create the client
$client = new Client();
```

Moving this block to the top of the startup file puts registration ahead of every Claude request, including the early one.